**Tracing a deleted Message Batch through compliance activities**

A call to `DELETE /v1/messages/batches/{message_batch_id}` on the Claude API removes a Message Batch and its results with it. To confirm afterward which batch was deleted, query the Claude Compliance API with `GET /v1/compliance/activities` and read the `message_batch_id` value, an ID shaped like "msgbatch_01HX...". The activity type that reports this deletion is `platform_message_batch_deleted`.